**Three pairs of Claude Managed Agents terms that are easy to mix up**

**Self-hosted sandboxes and Self-hosted Claude Managed Agents.** The names differ by a few words, but the scope differs a great deal. A self-hosted sandbox moves only the execution of the agent's tool calls onto your infrastructure, and Claude continues to run on Anthropic's side. Self-hosted Claude Managed Agents moves the whole service, so that you host four things: the API, the agent loop, the storage and the sandboxes.

**Memory stores and Dreams.** A memory store is data. It is a collection of text documents that an agent reads and writes, which is how information survives from one session to the next. Dreams is a job that operates on that data. Its inputs are a memory store and the transcripts of past sessions, and its output is a new memory store with the content reorganized. Memory stores also work with self-hosted sandboxes: your worker downloads the store into the sandbox and syncs it back to the store.

**Event deltas and webhooks.** Both tell your application that something is happening, through different channels. Event deltas travel on the session event stream and carry live previews of the agent's response text while the model is still generating it. Webhooks are notifications sent to an HTTPS endpoint of yours when events occur in your Managed Agents resources, for example when a session's status changes. An interface that displays a reply as it forms needs event deltas. A backend service that must react to a session's new status needs webhooks.